**How to get a first Zoom Video SDK UI Toolkit app running**

These steps draw on the ui-toolkit skill of the partner-built Zoom plugin in Anthropic's knowledge-work-plugins repository. The UI Toolkit is Zoom's prebuilt video interface library for the web.

1. **Pick an official Zoom sample on GitHub.** React developers have videosdk-zoom-ui-toolkit-react-sample (Hooks, TypeScript), Vue.js developers videosdk-zoom-ui-toolkit-vuejs-sample (Composition API), and Angular developers videosdk-zoom-ui-toolkit-angular-sample (Services, Guards). For vanilla JS there is videosdk-zoom-ui-toolkit-javascript-sample.

2. **Set up token generation on the server.** The videosdk-auth-endpoint-sample repository shows Node.js generation of the JWT (JSON Web Token).

3. **Choose features.** Feature configuration uses the `featuresOptions` structure. It spans audio/video options, chat, users, settings, virtual background, theme customization and view modes. Recording and captions are configured there as well, but they are paid features.

4. **Start the session and plan its end.** `joinSession()` starts a video session, and `closeSession()` ends it and removes the UI:

```javascript
uitoolkit.joinSession(container, config);
uitoolkit.closeSession(container);
```

To leave while keeping the UI intact, call `leaveSession()`, which leaves without destroying it. To clean up the UI Toolkit instance itself, call `destroy()`; the skill says always to do so on cleanup.

5. **Check the usual suspects if something fails.** The skill's list of common problems comprises session join failures, components not showing, CSS not loading, an invalid JWT token and the React 18 peer dependency error. It refers readers to troubleshooting/common-issues.md for these.